`latest` doesn't count as equal to the newest version number of a skill in self-hosted Claude Managed Agents releases after 0.17.0. Those releases began requiring a coordinator and its subagents to write one skill's version identically, and sessions don't start when the values differ. Choose a single value for the skill, update the subagents to use it, and point the coordinator to those updated subagents.